A risk manager is deciding whether connecting Claude to the firm's Clear Street accounts would help with her margin questions, and she wants to know which tools touch that subject.

The Clear Street Studio connector for Claude lists five margin tools, each with the prefix `studio-public-api.`:

```
studio-public-api.get_regt_margin
studio-public-api.create_regt_margin_simulation
studio-public-api.get_portfolio_margin
studio-public-api.get_portfolio_margin_details
studio-public-api.get_market_maker_margin
```

Two names contain `regt_margin`, two contain `portfolio_margin`, and one contains `market_maker_margin`. One of them begins with `create_`, while the marketplace listing describes the connector as a whole as read-only, unable to place orders, move cash or change accounts. To use the connector she needs a Clear Street Studio login with AI connector access enabled, which a Clear Street representative turns on, and Claude sees only what her Studio permissions allow.